**Reference card: where `prefix_mismatch_behavior` goes, and who can see the 400**

`prefix_mismatch_behavior` is a beta setting for Claude models with preserved thinking, including `claude-fable-5-2`, `claude-opus-5-6` and `claude-sonnet-5-6`. It tells the API what to do with a thinking block that fails the prefix check, meaning the content ahead of the block differs from what the block recorded. The related 400 error reads "The block is bound to a different conversation."

| | Message Batches item | Token counting (Claude API) |
|---|---|---|
| Can it get that 400? | Never, while the setting is unset | Yes, it can |
| How is the setting supplied? | In `block_binding`, inside the item's `params.thinking` | Accepted under the beta header shown below |

**Placement in a batch.** The setting is chosen item by item, so two items in one batch can differ. An item that uses it includes this inside its `params`:

```json
"thinking": {
  "type": "adaptive",
  "block_binding": {"prefix_mismatch_behavior": "error"}
}
```

**Header for counting.** A token counting request that sends the setting also sends:

```text
anthropic-beta: thinking-binding-controls-2026-08-01
```

Messages requests need this identical header for the setting, so an HTTP helper that already adds it for Messages calls can add it for counting calls.

**Reading the first row.** A pipeline that counts tokens first and batches afterward can stop at the counting step on a conversation that an unset batch item would have taken without the 400. Handle that error around the counting call.

**Platform scope.** The right-hand column is documented for the Claude API, along with two related points: dropped blocks are excluded from the count, and the `input_transformations` array, which reports dropped blocks on Messages responses, isn't returned.